A benchmark score is the percentage of tasks an AI model gets right on a standard test, and it carries information only about what that test covers. The Claude Academy course AI Fluency for Scientists (beta) draws a practical rule from this: before trusting a score, find out what the benchmark behind it tests.